`inference_geo`, the Messages API parameter that controls where Claude's inference runs, is available on three platforms: the first-party Claude API, Claude Platform on AWS, and Claude Models on Google Cloud (Anthropic managed). It requires a Claude 4.6 or later model. The OpenAI SDK compatibility endpoint is an exception: `inference_geo` is not available to requests sent through it.